Checking the links in changed files of the anthropics/claude-cookbooks repository is the job of `/link-review`. Validating references to Claude models falls to `/model-check`, and a review of a notebook's quality is done with `/notebook-review`. All three can be used both in Claude Code and in CI, and the Claude Cookbooks CLAUDE.md lists them as the repository's slash commands.